A plugin can be missing from one member's Claude Desktop even though a Claude for Government administrator installed it for everyone, because members are allowed to remove such plugins. The removal lasts: on the device where the member took the plugin out, it remains gone. This applies to plugins whose install behavior on the **Plugins** card is **Auto-install**, the option that installs a plugin for members automatically.